**Does Agemo use CodeWords for its own work?**

It does. Agemo uses CodeWords, its Claude-powered workflow automation platform, internally to build automations for its own product, operations and marketing workflows. Those automations replace manual processes and reduce the company's reliance on SaaS (software-as-a-service) tools. Agemo also uses AI to draft emails for new feature launches and to push code for review. Co-founder Aymeric Zhuo put this in context in Anthropic's case study: "We've never been a pre-AI company. We started in the AI phase and our product has AI at its core."